Once a subtitle translation job starts, the editors at a documentary distributor see only a spinner. If someone notices that the wrong dialect was requested, all they can do is wait for the end and resubmit. The developer wants live progress, a correction box and a stop button.

The session event stream in Claude Managed Agents (beta, header `managed-agents-2026-04-01`) covers all three. It lets a developer send events, stream responses, and interrupt or redirect a session while it runs. Incoming `agent.*` events, such as messages and tool use, can replace the spinner. The correction box sends a `user.message` event to steer the work in progress. The stop button sends `user.interrupt`. If the session is working toward an outcome, a rubric-graded target, that interrupt pauses the work and marks the `result` of `span.outcome_evaluation_end` as `interrupted`, after which a new outcome can be started.